When planning an upgrade of a Claude Enterprise MCP tunnel, an operator may want to know which versions exist and what their digests are. The upgrade itself is treated as a migration, the same category as moving off the research preview. The two pieces of data, versions and digests, are attached to the tunnel's releases and appear under the reference heading Releases.